The stored account ID, saved on your server when a logged-in user starts adding Sign in with Claude (beta), is checked before the code exchange. If that account is no longer logged in to this browser's session, or no one is, redirect to an error page without exchanging the code. Otherwise skip the email lookup and store the ID token's `sub` claim on that account, or show an error if another account has it. After linking or showing an error, delete the account ID, `state`, `nonce`, and code verifier so that nobody can reuse them.